# Questions from Claude Tag admins about appointing channel managers

A Claude Tag admin is a member whose custom role has the **Claude Tag Admin** permission, available on the Enterprise plan for administering Claude in Slack. With **Identity & Access** also set to **Can manage**, an admin can appoint channel managers, who set up Claude in individual channels.

**Where do I add one?**
Open **Claude's access > Channels**, go to the channel's page, and select **Add managers** in the header to pick people or groups. Only public and private channels qualify. An unlisted channel needs Claude added in Slack first.

**I added someone and they show Not in effect. Why?**
The manager role needs the **Custom roles** access level. For you to move a member there, your role needs **User Management** at **Can manage**. Otherwise they're added but inactive until their level is changed on the Members page.

**What if our identity provider manages levels?**
The Members page can't change them, and the move is skipped. Map an identity provider group containing the managers to **Custom roles**.

**Why can't I select an Owner?**
Owners can configure every channel, so they're labeled **Already has full access**.

**Can I attach another permission to the manager role?**
Create a separate role instead. Changing the permissions on the Roles page makes **Add managers** refuse additions and removals until the role holds exactly **Claude Tag channel setup** again. Its group and members are preserved.

**Why does my Configure page have a tab the manager lacks?**
The **Admin** tab is shown to Owners and Claude Tag admins. Its **Channel settings** card holds some of the channel scope's settings from admin settings.